A climbing gym hands a Claude agent its wall-layout spreadsheet and collects the route-setting plans that come back. The collection loop tries to fetch everything it sees, the original spreadsheet included, and the developer has been filtering by guessing at names.

In Claude Managed Agents, the file list for a session (one run of an agent) holds the files you mounted as well as the output files. The Anthropic Java SDK gives each entry a `downloadable()` value to check. That value is optional, so `.orElse(false)` treats a missing one as not downloadable and the loop skips the entry.

```java
var page = client.beta().files().list(FileListParams.builder()
    .scopeId(session.id())
    .addBeta("managed-agents-2026-04-01")
    .build());
for (var entry : page.autoPager()) {
    if (!entry.downloadable().orElse(false)) continue;
    System.out.println(entry.id() + " " + entry.filename());
}
```

The download call belongs after that `continue` line. The listing uses the `managed-agents-2026-04-01` beta.